**The `model` field with an effort level (Claude Managed Agents, beta)**

An agent's `model` field accepts an object holding both the model ID and an effort level:

```
model: {"id": ..., "effort": ...}
```

Setting effort above the model's default is a recommended way to improve accuracy in agents that answer one question at a time, such as document Q&A, tutoring or support agents. One limit applies to Claude Fable 5.2 and Claude Mythos 5.2: on those models, go above `high` only where a gain has been measured.